A no-op update, in Claude Managed Agents, is a `POST /v1/agents/{id}` request that changes nothing about the agent (the stored configuration of model, system prompt, tools, MCP servers and skills). It creates no new version. The agent's version number, a sequential integer that increments only on updates that change the agent, stays where it is, and the response returns the current version. One caveat applies when the request carries the optional `version` field: a value that doesn't match the current version still produces a 409.